According to its README, the Product Counsel Plugin in Anthropic's claude-for-legal repository produces drafts for attorney review and never legal conclusions. The plugin reads the documents, applies the company's playbook, finds the issues and drafts the memo; a lawyer then reviews, verifies and decides. The README names three safeguards: citations are tagged by source, privilege markers are applied conservatively so that nothing waives by accident, and consequential actions such as filing, sending and executing are gated behind explicit confirmation.